**One function for several models, with different reasoning settings**

Kenji writes a Python script that tests a contract-review agent on several Claude models, Haiku included. He wants the larger models to reason carefully and wonders whether one set of parameters fits them all.

In the Anthropic Python SDK, adaptive thinking and the effort level go on the Messages request as `thinking={"type": "adaptive"}` and `output_config={"effort": "high"}`. The Claude Cookbook guide "Cost Optimization on the Claude API" (August 9, 2026) leaves both out for Haiku, noting that Haiku takes neither thinking nor effort. Kenji can add them conditionally, with `HAIKU` holding his Haiku model ID:

```python
extra = {}
if model != HAIKU:
    extra |= {"thinking": {"type": "adaptive"}, "output_config": {"effort": "high"}}

r = client.messages.create(
    model=model,
    max_tokens=4096,
    messages=messages,
    **extra,
)
```

The same function then serves every model in his comparison.